**Our brand voice guide is already approved. I assume the handoff skill in the Brand Tone Skills - Automations.app plugin only prepares it for Claude, since it's in the Claude marketplace?**

No, it is meant for other agents as well. The marketplace listing describes brand-voice-agent-handoff as the skill to use when handing brand rules to ChatGPT, Claude or other AI agents. It starts from an approved brand voice guide and converts that guide into three things: concise, reusable AI writing context, templates, and review instructions. The skill is one of 12 independent AI agent skills in Brand Tone Skills - Automations.app, a plugin in the Claude marketplace on claude.com.